A developer porting an invoice-reading tool to Microsoft Foundry searches the platform's model list for the eight-digit date in `claude-haiku-4-5-20251001`, the name her tool uses for Claude Haiku 4.5 on the Claude API. She finds no entry carrying that date and wonders whether she is searching the wrong way.

She is, because naming differs by platform. On the Claude API, models from before the Claude 4.6 generation include a snapshot date in their ID. Three platforms list these earlier models by an ID without the date: Microsoft Foundry, Claude Platform on AWS and Amazon Bedrock (`bedrock-mantle`).

Each of the three has its own model table, which gives the ID to use, so she should take the string from the Microsoft Foundry table. Bedrock needs particular care, since its `bedrock-runtime` endpoint does keep the date, as in `anthropic.claude-haiku-4-5-20251001-v1:0`.